Seven HubSpot sales workflows are gathered in one plugin in the Claude plugin marketplace. Three of them concern conversations with customers: call prep, call logging and follow-up drafting. Two deal with contacts, namely contact import and contact lookup. The remaining two are the daily brief and the pipeline overview. HubSpot Sales is the name of the plugin that brings all seven to Claude.